**Replacing the SSH settings folder without setting a time limit**

To end up with no time limit after replacing the Claude Desktop SSH settings folder on a host, remove the settings file from the new folder before the swap. The commands that build `/etc/claude-desktop-ssh.new` write a `settings.json` containing `unattendedLimitMinutes`, so the file is there until someone deletes it. While the new folder still sits beside `/etc/claude-desktop-ssh`, root runs this in a terminal on the host:

```bash
rm -f /etc/claude-desktop-ssh.new/settings.json
```